A technical writer wants her agent to read a folder of reference material inside its sandbox. While editing the allowed paths she sees two entries under `/dev` that look unrelated to her work and considers deleting them.

She is using the NVIDIA OpenShell quickstart for Claude Managed Agents in `anthropics/claude-quickstarts`. There, `policy.yaml` is the file that states what the sandbox may touch, and OpenShell denies file access that it does not allow. Each path the agent needs goes into `read_only` or `read_write`; a folder the agent only reads belongs in `read_only`.

The two device entries must be left alone. `/dev/ptmx` and `/dev/pts` have to stay writable, or every bash call the agent makes fails. Once the path is added she creates a new session, since an edit to `policy.yaml` reaches new sandboxes only.